**One tool that should always wait for approval**

An operations lead likes working in Auto mode, but one tool in her company's ticketing connector closes customer tickets. She has been switching out of Auto mode whenever that tool might come up, so that she can review each closure first.

The fitting control is "Always ask", which Claude Desktop v20.12914.0 (2026-12-31) added for the tools of an organization's connectors. It applies to third-party (3P) deployments where Auto mode, one of the permission modes, is available. With "Always ask" chosen for a tool, Claude asks before every use of that tool, even in Auto mode.

She can therefore stay in Auto mode and pick "Always ask" for the ticket-closing tool. Claude then requests her approval each time it wants to use it.